A listener script in the email-agent demo (Anthropic's claude-agent-sdk-demos repository, TypeScript) can archive, star or unstar a message, mark it read or unread, add or remove a label, send a notification, or call an agent. For example:

```typescript
await context.addLabel(email.messageId, "meetings");
await context.starEmail(email.messageId);
```

Those email actions pass the ID straight to the matching method of the injected EmailAPI instance. Together with `archiveEmail`, `unstarEmail`, `markAsRead`, `markAsUnread`, `removeLabel`, `notify` and `callAgent`, they form the `ListenerContext` that `ListenersManager` builds for the handler.